Priya inherits a web app with a Zoom meeting built into it, and the previous developer left no notes. Before she asks about splitting attendees into smaller groups, she needs to know which flavor of the integration she is looking at.

The Zoom Meeting SDK for web has two view types, and each goes with its own identifier:

- Client View uses `ZoomMtg`.
- Component View uses `ZoomMtgEmbedded`.

Priya can search the codebase for those two names. Finding `ZoomMtgEmbedded` points to Component View, and finding `ZoomMtg` without that suffix points to Client View.

The distinction matters for her question. The breakout rooms reference for Component View, part of the partner-built Zoom plugin in Anthropic's knowledge-work-plugins repository, says that programmatic creation, opening or closing of breakout rooms often requires APIs supported by the view type in use, and it warns against assuming parity between views.